**Q: Org-wide settings during EFS setup: which IAM actions? Claude Platform on AWS, custom policy.**

Four `aws-external-anthropic` actions cover organization-level settings when you set up Enterprise Frontier Safeguards (EFS, beta). Allow them on `Resource: "*"`.

To see what Anthropic has approved for your organization, the principal uses `GetAccountPrograms`. Your organization's policy for new workspaces takes a pair: `GetAccountWorkspacePolicy` shows it and `UpdateAccountWorkspacePolicy` changes it. `UpdateComplianceSettings` changes the Compliance API setting, which matters because Anthropic refuses the EFS save when the Compliance API is off and Access Transparency therefore can't turn on.

Keep these four in the policy next to the six storage-destination actions, even if the "IAM actions for Claude Platform on AWS" page doesn't list them.